**Reading a month's profit from revenue to net income**

A fixed row order carries the reader from the month's revenue to its bottom line in Anthropic's small-business plugin. Revenue and COGS (cost of goods sold) subtotals come first, then bold Gross Profit and bold Gross Margin %, shown as a percentage. Each operating expense category follows on a separate row, then Total Operating Expenses, and finally Net Income in bold. The figures are copied from the ledger for the target month under Category and Amount columns, with a month-over-month column only where prior-month data exists. This layout is the P&L sheet of the month-end-prep skill's close packet workbook.